Running a weekly competitive analysis, or combing customer interviews for pain points a team may have overlooked, is the kind of real work one HubSpot executive says should be handed to Claude. "If you only use Cowork for five-minute chores, you'll never feel the step-change in leverage," cautioned Kolin Koehl, Sr. Director of Product Management and GM of Service Hub. Koehl offered this guidance to other teams considering Claude Cowork, Anthropic's product for autonomous task completion with local file access.